**We're a small product team and our PM lives in spreadsheets. Did Figma say anything about whether Claude helps people like that, or engineers who hate fiddling with styles?**

It did. In Anthropic's case study on Figma, Alex Mullans, a product manager at Figma, described both groups. He said that with Claude, product managers "who think in spreadsheets and data tables can now create visual prototypes to communicate their ideas." For engineers, he said they "can quickly mock up interfaces without spending time with CSS," the language used to style web pages. The context is Figma Make, the Claude-powered tool that turns a typed prompt or an existing Figma design into an interactive prototype or app. These are Mullans's observations about how people use the product.